**Interview debrief synthesis in Claude Cowork**

After a round of interviews, each interviewer submits a scorecard, and the panel meets in a debrief to compare notes. Claude Academy teaches an HR workflow of about 10 minutes in Claude Cowork that prepares for this meeting. Cowork reads the scorecards and writes a debrief brief, a document showing where the panel agreed, where it split and what remains to be resolved. The hire or no-hire decision stays with the panel.

The suggested prompt is:

```
Synthesize the interviewer scorecards into the debrief brief: where the panel converged, where they split, which signals are strong versus anecdotal, which competencies weren't covered, and the three questions to resolve in the debrief. Do not recommend hire or no-hire; that decision belongs to the panel.
```

Three parts of this prompt do particular work. The closing sentence states what not to do. It is there because Claude does not make hiring decisions, and the brief exists to organize evidence so that the people in the room can decide.

The phrase "strong versus anecdotal" asks for the evidence to be weighed. A pattern that shows up across four scorecards is then treated differently from an aside made by one interviewer.

The phrase "which competencies weren't covered" asks for what is missing. Cowork compares the scorecards with the competency rubric, which is the role's set of evaluation criteria, and the panel learns where it would be deciding without evidence. This check relies on the rubric and the interview plan sitting in the same working folder as the scorecards, so that convergence and gaps are measured against the bar set for that role.